Claude's voice mode can act in the tools that a user has connected, with Claude asking permission first. Anthropic's July 23, 2026 announcement gives three examples. Someone running late can ask Claude to push a Google Calendar meeting by 30 minutes. A conversation about a client pitch can be turned into a one-pager in Canva. Claude can also summarize the emails received that day and draft responses to the most critical ones.